**How do I tell the Claude upgrade command what to touch?**

*Planning a rollout in stages: a couple of files, then a folder, then everything. Is there a path option?*

The `migrate` subcommand of the `claude-api` skill takes its scope from ordinary words in the prompt. Your three stages map to three prompts in Claude Code, from narrowest to widest:

```text
/claude-api migrate apps/api.py and apps/worker.py to the latest Claude Opus model
```

```text
/claude-api migrate everything under src/ to the latest Claude Opus model
```

```text
/claude-api migrate this project to the latest Claude Opus model
```

The first covers specific files, the second one directory, and the third the whole project. Swap in your own file and directory names. When the scope is unclear, the skill asks before editing.